**Review comments on a proposed Claude Code agent team prompt**

A colleague submitted this prompt for an in-process agent team, the experimental Claude Code setup in which a lead session directs teammate sessions:

```text
Spawn three teammates and give each its own permission mode.
Each teammate should launch a research subagent with
run_in_background: true. The teammates don't need to talk to each other.
```

**Comment on line 1.** Permission modes can't be set per teammate at spawn. If the goal is fewer interruptions, pre-approve common operations in the permission settings before any teammate is spawned, which reduces teammate permission prompts.

**Comment on lines 2 and 3.** This request won't behave as written. Background work started by a teammate can't outlive the lead's process, so subagents of an in-process teammate run in the foreground. A teammate's `run_in_background: true` request fails, sometimes with an error and sometimes by running silently in the foreground. Moving the flag into the subagent definition doesn't help, since Claude Code returns an error when a teammate spawns a subagent whose definition sets `background: true`. Subagents launched from the main conversation are outside this restriction and follow the background default.

**Comment on the last sentence.** Work with no inter-agent coordination is better suited to plain subagents, which handle research or verification within one session. If the author would rather run separate sessions personally, Git worktrees allow that without automated team coordination, and cross-session messaging lets Claude carry findings between those sessions.